A Claude Console organization can see an automatic top-up while it still holds unspent credits from its Claude Max, Ultra, or Team plan. The cause is that auto-reload compares the threshold against purchased credits alone and ignores the included ones. As for spending order, Claude API usage draws down the plan's included credits first and turns to purchased credits afterward.